**A colleague told me Anthropic's Slack version of Claude isn't just an engineering thing and that non-developer teams have it in their channels too. Is she right?**

She is, going by Anthropic's own description. On the page for its webinar "How Anthropic works with Claude Tag in Slack", Anthropic said that @Claude, also known as Claude Tag, sat in the company's Slack channels across four areas: engineering, GTM, support, and data science. Engineering was one of those four. The page made this statement alongside its report that Anthropic had run on @Claude in Slack for the past year.